Each time a lift closes, a ski resort's guest-messaging bot on the Claude API gets a flood of questions, runs into its input-token rate limit, and then sits quiet for a while. Every request carries the same long block of trail maps and resort policies.

Prompt caching helps with the limit as well as the bill. It stores a repeated prompt prefix, marked with `cache_control`, so that later requests read it back. On the Claude API, those cache reads do not count toward input-token rate limits on most models. Haiku 3.5 is the documented exception.

An entry that is still alive when the next flood arrives therefore leaves more of the limit free. For quiet spells of 5-60 minutes, the 1-hour lifetime keeps the entry alive, at a write price of 2× base input:

```json
"cache_control": {"type": "ephemeral", "ttl": "1h"}
```